# Decision guide: where and how to write a plugin's MCP config

This guide follows the cowork-plugin-customizer skill from the cowork-plugin-management plugin in Anthropic's knowledge-work-plugins repository. A plugin's MCP config is the file that lists the MCP servers (connectors) it uses.

**Which file should be edited?** Open `plugin.json` and look for an `mcpServers` field.

- If the field gives a path, as in `"mcpServers": "./config/servers.json"`, edit the file at that path.
- If there is no such field, use the default, `.mcp.json` at the plugin root.
- If the field points only to `.mcpb` files, which are bundled servers, create a new `.mcp.json` at the plugin root.

**Which format should the file use?** According to the skill, both wrapped and unwrapped formats are supported. Its example is in the wrapped format, with servers nested under an `mcpServers` key:

```json
{
  "mcpServers": {
    "github": {
      "type": "http",
      "url": "https://api.githubcopilot.com/mcp/"
    }
  }
}
```

**Where does the URL come from?** Take it from the `url` field in the results of `search_mcp_registry`, the tool that searches the MCP directory.

**What if the directory entry has no URL?** Some entries lack one because the endpoint is dynamic, and the admin provides it when connecting the server. Such a server can still be referenced by name. When the server name in the config matches the name of the directory entry, the skill says that this is treated the same as a URL match.